Catching a hardcoded credential in TypeScript takes two checks in the hookify plugin, which turns markdown rule files into hooks. The path of the edited file (`file_path`) is matched against `\.tsx?$`, and the content being added (`new_text`) is matched against the pattern below. Both checks use the `regex_match` operator under `event: file`.

```
(API_KEY|SECRET|TOKEN)\s*=\s*["']
```

When both match, the rule's message reads "Use environment variables instead of hardcoded values." The hookify README gives this example the name `api-key-in-typescript`.